**Is there a switch for Claude Code's telemetry? And why would a CMEK customer care about it?**

The switch is an environment variable. Setting `DISABLE_TELEMETRY` to `1` turns off Claude Code's operational telemetry:

```bash
export DISABLE_TELEMETRY=1
```

It matters for customer-managed encryption keys (CMEK) on Claude Platform because of one specific setup. When Claude Code connects through an LLM gateway or proxy, meaning it runs with a custom `ANTHROPIC_BASE_URL`, CMEK does not apply to that operational telemetry. If your developers' machines have `ANTHROPIC_BASE_URL` pointed at a gateway and you don't want that telemetry sent outside your key's coverage, set the variable in the same environment.